A podcast show-notes generator carries long turns across several requests. Now and then a follow-up request hits an error or simply hangs, and the developer's workaround is to throw the token away and regenerate the notes from scratch.

That is unnecessary with Resumable Messages, the Claude Platform beta (header `resumption-2026-10-08`). A resuming request, meaning one that sends a resumption token to carry on a turn, can be sent again with the same token in these cases:

- It fails with a 429 error.
- It fails with a 5xx error, including a 529 whose code is `resumption_token_check_unavailable`.
- The stream delivers an `error` event.
- The response never arrives.

A 400 error with a `resumption_` code is a different matter and has a fix specific to the code. The developer should also expect a charge for each retry that the API serves.